Websites and tracking hostnames, goals and funnels, publishers and products are all parts of a Eulerian tracking setup that Claude can manage in conversation. Campaigns, profiles, sections, labels, custom parameters and the SEM accounts, campaigns and creatives belong to the same setup. Claude reaches them in a Eulerian Technologies account through the Eulerian Marketing Platform MCP, whose Claude marketplace listing files them under collect and tracking configuration.